`BetaManagedAgentsUserToolConfirmationEventParams` answers a paused tool call in a Claude Managed Agents (beta) session from C#. `ToolUseID` names the call, and `Result` is "allow" or "deny". A client sends it when a `BetaManagedAgentsAgentToolUseEvent` or a `BetaManagedAgentsAgentMcpToolUseEvent` arrives with evaluated permission "ask". The MCP event also carries `McpServerName`, the server that the tool belongs to.

```csharp
await client.Beta.Sessions.Events.Send(session.ID, new()
{
    Events = [new BetaManagedAgentsUserToolConfirmationEventParams { ToolUseID = call.ID, Result = "allow" }],
});
```